Standing in a store aisle with a list sorted by family member, Robert, a postal carrier with one free Saturday, keeps jumping from his wife's entries to his daughter's to his dad's to work out what this particular shop sells. Claude generated the list organized by recipient, which suits choosing gifts but is awkward for buying them. Before he leaves home, Robert can ask Claude to regroup it: "Reorganize this list by store type rather than by person." The result puts everything he needs from one store, such as Target, together in one place, so he doesn't have to bounce around the list. He makes the request in the same conversation, once Claude has generated the ideas.